"Specialist team" is the seventh archetype (starter agent pattern) in the examples bank of Anthropic's launch-your-agent skill for Claude Managed Agents. It consists of a coordinator that delegates to a small roster of scoped specialists, covering research, review and write roles, who work in parallel. The `CMA_coordinate_specialist_team` cookbook is its official basis. Next directions listed for it are per-specialist models and tools, and an escalation tier on Opus.